# How to Find an Outreach Hook with Common Room's compose-outreach Skill

A hook is the specific reason a message gives for contacting someone now. The compose-outreach skill, part of the partner-built Common Room plugin in Anthropic's knowledge-work-plugins repository, gives Claude this procedure for finding one.

**Start in Common Room.** Pull the target's recent product activity and engagement, community activity, third-party intent signals (job postings, news, funding) and relationship history (prior contact, meetings, email opens). When the user names a person, research that person. When the user gives only a company, choose the best contact by title, engagement and role. Anyone who has opted out is left out and cannot be researched, drafted for or enrolled through this skill.

**Search the web only when needed.** Strong Common Room signals mean web search is skipped. If signals are thin, or the user asks for external hooks, run these queries, the first covering the last 30 days:

```
"[company name]" funding OR acquisition OR launch OR announcement
"[contact full name]" "[company name]"
```

Favor public results less than two weeks old that show change: growth, a new role, a new product or a new market.

**Check Spark, if available.** The contact's Spark summary, in the `sparkSummary` field, supplies persona, background and influence signals. These shape the tone and angle of the message.

**Keep one to three hooks.** Rank the candidates on three criteria:

- Recency, meaning the last 7–14 days.
- Specificity, meaning a concrete action the target took. A community question or a new hire wave qualifies, while "I noticed you're a customer" and a general industry trend do not.
- Relevance to what the user's product delivers.